Three Fable models, three Opus models, two Sonnet models and one Haiku model add up to a nine-model list for classifier refusals, meaning Messages API responses whose `stop_reason` is `refusal` because a safety check declined the request. Spelled out, they are Claude Fable 5.2, 5.1 and 5, Claude Opus 5.6, 5.5 and 5, Claude Sonnet 5.6 and 5.5, and Claude Haiku 5.5. No version of Claude Mythos appears. This is the set on which refusals are available for Claude Platform on AWS.